**Which credential each provider needs**

The credential that a GitHub workflow needs for running Claude Code depends on the provider it picks. An API key or an OAuth token serves the direct Anthropic API, the default choice. Amazon Bedrock and Google Vertex AI work differently, since both rely on OIDC authentication exclusively, and they are switched on with the `use_bedrock` and `use_vertex` inputs. These three methods make up the "Using Cloud Providers" list in the README of the Claude Code Base Action.